A museum's voice guide is swamped when a tour group arrives and then sits idle for half an hour. The first visitor after each lull waits noticeably for an answer.

The cached prompt has expired. Entries in the Claude prompt cache have a TTL (time to live), 5 minutes by default. A re-warm is a repeated `max_tokens: 0` request that writes the prefix marked by `cache_control`. Scheduled re-warms are needed only when traffic has gaps longer than the TTL. Real requests arriving more often than every 5 minutes keep the cache warm unaided, so steady traffic should not get an interval re-warm.

Bursty traffic with long idle gaps, like the museum's, has two options on the Claude API. The guide can re-warm on a schedule just under the TTL, or switch to `ttl: "1h"` and re-warm less often.